**What turns a plugin into a mod**

A Claude Code plugin becomes a mod when it tells Claude Code where its JavaScript or TypeScript event-handling code lives. That information belongs in the plugin's `hooks/hooks.json`, which is read at plugin load time. Write a single path there, resolved relative to `hooks.json` itself, under the key `modules`. For code saved as `hooks/register.js`, the entry is `"modules": ["./register.js"]`. Mods call for Claude Code v2.1.287 or later.